**Q: Airwallex MCP server for Claude: I sign in with sandbox credentials, correct?**

Correct. Developers get started with the Airwallex Developer MCP server, a Model Context Protocol server listed in the Claude marketplace, by using their Airwallex sandbox credentials. The listing says, "Use your sandbox credentials to get started!" That matches what the server is built around, since it brings sandbox testing tools to Claude along with Airwallex documentation and API references, so that developers can work on integrating with Airwallex capabilities.